**The `model` value on this refusal isn't the model I requested. Did my request get misrouted?**

If you have fallback set up, that is what you should expect when all the models say no. Fallback retries a declined Claude API request on another model. When every model declines, the response you receive is the refusal from the last one, and `model` names that last model, not the one you started with. This is the most common reason for seeing `stop_reason` set to `refusal` despite having fallback in place. Your next step is to retry on another model yourself, if the refusal's category allows that.